The adjacent families sweep is a step that the `/ip-legal:clearance` skill in Anthropic's claude-for-legal repository requires before a trademark triage concludes. Claude is instructed to identify 3–5 adjacent word families that the practitioner should also search, and then to ask the user to confirm the list or add to it. The skill's stated reason is that a clearance limited to exact and near-exact matches misses the marks a competitor adopted because the proposed mark was taken.